A real estate agent saved his listing-description style in Claude, then asked in a new chat, "write something up for the house on Elm Street." The text came back generic, with none of his usual structure.

His saved style is a Claude Skill, which Claude loads when a request references the skill's name or description. To see whether it loaded, he looks in Claude's thinking for "Reading [skill's name]". If that line is missing, the task as he described it didn't match the skill's name or description. He has three fixes: reword his request, adjust the skill's name or description, or mention the skill by name. Then he tries again and looks for the line once more.

Skills are available on Free, Pro, Max, Ultra, Team and Enterprise plans and need the Code execution and file creation setting turned on.